The gotchas file for cash-flow-snapshot, a skill in Anthropic's Small Business plugin, marks it as a mistake to pull only the line items labeled "recurring" in QuickBooks. According to the file, many small and medium businesses don't tag fixed costs consistently, so such costs can be hidden in one-off accounts payable (AP) entries. Rent is its example: it may appear as a one-off vendor bill each month.